**Q: With the Claude Code Migration Kit, if a fixer agent spots a bad translation rule mid-batch, it just corrects the rulebook on the spot, right?**

No. The CLAUDE.md of Anthropic's Claude Code Migration Kit makes the rulebook, the migration's rules kept at `migration/RULEBOOK.md`, read-only inside any loop. Implementers, reviewers and fixers all cite it, and none of them edits it. An amendment is queued for the human and applied between batches, so the fixer in your example leaves the file as it is. The reason is given in one sentence: "The graded party does not relax its own grader."